Kenji, a platform administrator, keeps a spreadsheet of what each agent run consumes. He estimates tokens from character counts and tallies web searches by scrolling through logs.

If the agent runs behind the server from the Claude Cookbook notebook "Hosting your agent" (May 22, 2026), the numbers are already in the stream. The Claude Agent SDK `ResultMessage`, the summary that ends a run, has a `usage` object. In the notebook's output it included:

- `input_tokens` and `output_tokens`
- `cache_creation_input_tokens` and `cache_read_input_tokens`
- `server_tool_use`, containing `web_search_requests` and `web_fetch_requests`
- `cache_creation`, containing `ephemeral_1h_input_tokens` and `ephemeral_5m_input_tokens`
- `service_tier`, `inference_geo`, `iterations` and `speed`

For the post-restart summary request, `service_tier` and `speed` were both `"standard"`, both `server_tool_use` counts were 0, and `iterations` was a list with one entry of token counts. Kenji can map these keys onto his spreadsheet columns.